**Telling whether a CMA Sandbox is suspended**

To see whether `cma-dispatcher` has suspended a CMA session's Sandbox, first find the Kubernetes Agent Sandbox API version in use, since each version expresses the state through a different field. A `v1alpha1` Sandbox is paused by a count, `0` rather than `1`, held in `spec.replicas`. A `v1beta1` Sandbox is paused by a named mode, `Suspended` rather than `Running`, held in `spec.operatingMode`.